Rafael works on an unreliable connection, and long answers from Claude Code were sometimes cut off after a streamed response failed. His teammate Hana, who is debugging the company proxy, has the opposite wish: she does not want a second kind of request to follow a streaming failure.

Both cases involve Claude Code's non-streaming fallback, the request it uses when streaming fails. Version 2.1.83 (March 25, 2026) raised the fallback's token cap from 21k to 64k and its timeout from 120s to 300s (local), so fallback requests were less likely to be truncated. Rafael gets those limits by updating, and `claude --version` shows whether he has.

The same release added the environment variable `CLAUDE_CODE_DISABLE_NONSTREAMING_FALLBACK`, which disabled the non-streaming fallback when streaming failed. Hana sets it while she investigates the proxy.